# Worked Example: Measuring What a Carpenter's Knowledge Adds

Benjamin Torralbo's home repair app MaestrIA, winner of the "Keep Thinking" Prize at the Built with Opus 4.7 Claude Code hackathon, shows how one person captured trade expertise in a file and measured the result.

**The expert.** Torralbo's father, Juan Rodrigo Torralbo, is a certified Maestro Mayor carpenter in Chiloé, Chile. His son, who apprenticed with him growing up and had never programmed before, credits him with 30 years of craft and the restoration of UNESCO-listed churches.

**The measurement.** An eval is a test that scores a system's output against known correct answers, called ground truth. Torralbo built an auditable 9-dimension eval against 12 real cases, with ground truth recorded by his father. "That eval, not my intuition, told me what was working and what wasn't," he said.

**The knowledge file.** Hours of interviews with his father were distilled into one JSON file, which is injected into every diagnosis. It contains:

- 17 diagnostic rules
- 7 native Chilote woods
- 16 terms of local trade dialect
- 19 benchmark prices
- 9 common mistakes of the craft

**The result.** With the system prompt untouched, that single file raised the eval seven points, from 74% to 81% against a human master's judgment. It is also why MaestrIA can report "rising damp on alerce wood siding" where a generic diagnosis would say "wood damage."

Torralbo called building the eval the single most important thing he did, and his advice to other builders was "Eval first, features later." In another hackathon, he said, "the eval would be the first commit."